**Q: New hire here. My first ticket says "send prompts to Claude from our Go backend." Am I supposed to hand-build HTTP requests, or is there a proper library?**

There is a proper library: Anthropic's Go client SDK. The client SDKs are Anthropic's general-purpose clients for the Claude Messages API, and the rule for choosing one is to match the language of your code. Eight languages have one: Python, TypeScript, C#, Go, Java, PHP, Ruby, and Rust. If a later ticket involves a Ruby worker or a PHP site, the same advice applies with that language's SDK. One caveat concerns maturity. The Rust SDK is still in beta, and it is the only one of the eight with that label.